**Q: After merging two subagents I have a pile of overlapping tools. What does Anthropic's single-agent-loop-kit say to do with them?**

The kit's merge step (step 2, `skill/steps/02-merge.md`) gives three instructions for combining the tool lists of the two subagents. First, remove duplicate wrappers around the same API, so that two tools calling one API become one. Second, look for cases where one tool's output is always the other's input. When that holds, write a single tool that does both lookups and returns both results. Third, group the tools by what the user wants, not by API. This work comes after writing the merged prompt and before updating the router.